**The `connections` block in a load summary**

The `connections` block of an MCP Inspector load-test summary reports on the sessions requested with `--load-connections` (HTTP and SSE only). It holds `requested`, `opened`, `failed`, `connectMs` and `errorMessages`. A connection that won't open lands here and is never counted in `errors` or `errorRate`; the run proceeds on the connections that did open.

```json
"connections": {
  "requested": 50,
  "opened": 48,
  "failed": 2,
  "connectMs": { "min": 8.2, "mean": 21.7, "p50": 19.4, "p90": 33.0, "p95": 38.1, "p99": 41.8, "p999": 41.8, "max": 41.8 },
  "errorMessages": [{ "message": "Too many sessions", "count": 2 }]
}
```